**I want to tweak the system prompt of the analyst in the assistant-ui Managed Agents quickstart. I'm guessing I just edit the Markdown file and re-apply, and it stays the same agent?**

Your guess is right. The agent is defined in `agents/spreadsheet-analyst.md`, where the frontmatter holds the model and tools and the prose is the system prompt. Edit that file, then run the `ant` CLI's apply command bare, with no arguments:

```bash
ant apply
```

This publishes a new version of the same agent, and the next session uses that version. The longer form, `ant apply agents environments`, is the one-time setup step that first creates the agent and its environment and records their IDs in `claude-lock.json`.